To save himself trouble, Omar planned to have his reporting tool ask for every permission a protected MCP server could possibly grant. The tool only reads files and builds a weekly summary from them.

MCP authorization (specification version 2026-07-28, for HTTP-based transports) points the other way. When implementing authorization flows, MCP clients SHOULD follow the principle of least privilege, which means requesting only the scopes (named permissions) that their intended operations need. For Omar's tool, the simplest guide is the server itself: if its 401 response has a `WWW-Authenticate` header with `scope="files:read"`, the client SHOULD use that value in the initial handshake. Should a later operation need more, the extra scopes can be requested incrementally through the step-up authorization flow, in which the client re-authorizes after a scope challenge.